# Amazon Bedrock guardrails named in a header and the Claude apps gateway

An Amazon Bedrock guardrail that managed settings name in a header is not forwarded by the Claude apps gateway. Claude Code 2.1.319 (November 6, 2026) added a warning to the gateway's start-up log for this situation. The warning is written when managed settings name a guardrail in a header and no `bedrock` upstream sets a `guardrail`.